**Plugins as the directory route for a local MCP server**

A plugin can include a local MCP server, one that runs on the user's machine, and it is the way to distribute such a server through the Claude directory. The developer includes the server in the plugin and submits the plugin for listing. An MCP Bundle (`.mcpb`), the single-click package for Claude Desktop, cannot serve this purpose, because the directory no longer accepts MCPB submissions.